A procurement officer asks Claude to set up an inbox rule that files every supplier message into a folder. A week later she finds a restricted quote in that folder and wonders how Claude handled mail it isn't supposed to work with.

Her company uses sensitivity label blocking, a beta for Claude Enterprise plans that keeps email and files with chosen Microsoft Purview labels from Claude. An inbox rule that Claude creates applies to email that arrives later, including email with a blocked label. The rule can move or copy that email, mark it as read, or set its category or importance. It can't forward, redirect, or delete email.

The rule filing the quote doesn't open it up to Claude. Label blocking still applies when Claude tries to read the email, and through the Microsoft 365 connector Claude gets a notice instead of the content.